**Questions and answers: network controls in the Claude Enterprise MCP tunnel Helm chart**

*Does the chart stop other workloads from calling the tunnel's proxy?*
Its NetworkPolicy blocks all ingress to the pods only where the cluster's network plugin enforces the policy, so verify that yours does. The proxy doesn't authenticate callers, and a process that reaches it reaches your MCP servers too.

*Is the egress policy required?*
No. Omit `networkPolicy` unless you use it. Setting `networkPolicy.egress.enabled: true` turns it on.

*How are MCP servers allowed under that policy?*
Each is an entry in `networkPolicy.egress.mcpServers`, matched by labels or by address:

```yaml
mcpServers:
  - {labels: {app: docs-mcp}, namespace: docs, port: 8080}
  - {cidr: 10.0.12.7/32, port: 9000}
```

*Why list servers that share the release's namespace?*
A default rule allows pods in that namespace, and it ends as soon as `mcpServers` has its first entry.

*What does a forward proxy change?*
The setup component and the tunnel client each need `HTTPS_PROXY`, with an address starting `http://`. Don't define `HTTP_PROXY`. Only connections to Anthropic pass through the forward proxy, so `NO_PROXY` isn't needed. If the egress policy is on, `networkPolicy.egress.anthropic` takes the forward proxy's port and IP ranges, such as `{port: 3128, cidrs: [10.20.0.15/32]}`.

*Where do images built for a forward proxy go?*
`gateway.image` describes `tunnel-gateway` and `tunnel.client.image` describes `tunnel-client`, each with a `repository` and a `digest`. Add a pull Secret to `imagePullSecrets` and create it ahead of deployment. After rendering the chart, confirm that its images show your digests.